`stream: true` and `client.messages.stream()` are the two streaming routes in the Anthropic TypeScript SDK, and streaming is the recommended fix for its long-request `AnthropicError`. That error is thrown for non-streaming Messages requests whose `max_tokens` exceeds 21,333. Pass `stream: true` when your code should read the events itself. Use `client.messages.stream()` and then `finalMessage()` when all you need is the complete message.

```typescript
const client = new Anthropic();

const stream = await client.messages.create({
  max_tokens: 30000,
  messages: [{ role: "user", content: "Hello, Claude" }],
  model: "claude-opus-5-6",
  stream: true
});
```